**Q: We moved our webhook receiver to a new host. For a Claude API organization webhook endpoint, which field holds the destination, and what's the difference between `name` and `description`?**

The destination is `url`, the HTTPS URL that deliveries are sent to. Its minimum length is 1, so it can't be an empty string. `name` is a short label for the endpoint, and `description` is where notes about it go. All three are optional in `POST /v1/organizations/webhooks/{webhook_endpoint_id}`:

```json
{
  "url": "https://example.com/hooks",
  "name": "ops-alerts",
  "description": "Moved to the new host"
}
```

Fields you leave out are not changed. The API is in beta, needs the header `anthropic-beta: webhooks-2026-10-07`, must be turned on for your organization by Anthropic, and isn't available with HIPAA readiness enabled.